Backtracking is common in agents: a plan fails at step eight and the agent wants to retry from step three. A Claude API message thread (beta) can't rewind like that. It only grows at the end, and the step-three response has already been continued, which each response `id` permits once. The agent opens a new thread with a create request containing the history up to the point it wants. In ordinary turns, always pass the thread's latest response `id` as `previous_message_id`.